Getting from a .pptx or .potx file to a packaged .skill file takes seven steps. After the user hands over the template, its layouts, placeholders and dimensions are extracted. Next, `skill-creator` initializes the skill structure, the .pptx goes into `assets/template.pptx`, and SKILL.md is written. Validation comes sixth, by producing a sample presentation, and packaging with `skill-creator` comes last. This sequence is the workflow of ppt-template-creator, a skill in Anthropic's anthropics/financial-services GitHub repository.